**Adding up wait time and outage time before enabling idle cleanup**

Suppose sessions in a Kubernetes install of self-hosted Claude Managed Agents wait at most 10 days for a message and the longest outage lasts 3 days. The idle limit should then be more than 13 days. A shorter limit risks a session whose new sandbox opens `/workspace` and finds fresh repository clones but none of its own files. The 7 idle days in the Amazon EKS example values file would be too short here, and the chart default of `0` would delete nothing for idleness. The limit is set in `cma-values.yaml` as `dispatcher.retentionDays`.